**`FileEditOutput` in the TypeScript Agent SDK**

`FileEditOutput` is the result type of the `Edit` tool in the TypeScript Agent SDK, and it holds the structured diff of the edit operation. `structuredPatch` lists the hunks, `originalFile` is a string or null, and `gitDiff` is the only optional top-level field. Its `status` is either `modified` or `added`.

```typescript
type FileEditOutput = {
  filePath: string;
  oldString: string;
  newString: string;
  originalFile: string | null;
  structuredPatch: Array<{
    oldStart: number;
    oldLines: number;
    newStart: number;
    newLines: number;
    lines: string[];
  }>;
  userModified: boolean;
  replaceAll: boolean;
  gitDiff?: {
    filename: string;
    status: "modified" | "added";
    additions: number;
    deletions: number;
    changes: number;
    patch: string;
    repository?: string | null;
  };
};
```